**Briefing: traffic that srt cannot read**

Request-level policy in the Anthropic Sandbox Runtime (srt) works only where the proxy can see requests. Several settings decide what happens elsewhere.

**Hosts under request rules.** Lists such as `network.allowRead` and `network.allowWrite` admit a host without an `allowedDomains` entry, although masked credentials still go by `allowedDomains`. A request to such a host that neither list covers is asked about, regardless of `allowedDomains`. When a rule has to read a host's requests, srt refuses the host unless `tlsTerminate`, its experimental in-process decryption of HTTPS, was set when the proxy started and `excludeDomains` leaves that host out. A tunnel to the host that conceals its requests, such as SSH or SOCKS, is asked about, and it is refused outright where a deny rule names the host.

**Who answers.** Library consumers reply to asked requests through `network.ruleCallbacks.ask` and evaluate an entry's `when` through `ruleCallbacks.holds`. Without those callbacks, both end in refusal.

**Opaque tunnels.** `network.refuseOpaqueTunnels` refuses every tunnel that the `filterRequest` callback cannot see into. That means any HTTP CONNECT that would not be TLS-terminated or carries no TLS, and every SOCKS CONNECT. With it on, HTTPS can be served only through `tlsTerminate`, and SSH carried over CONNECT (such as `GIT_SSH_COMMAND`) stops working through the proxy. Each refusal is recorded as a violation.

**Unix sockets.** These local IPC sockets are blocked by default on macOS and Linux. macOS accepts a path allowlist in `allowUnixSockets`, for example `["/var/run/docker.sock"]`, or `allowAllUnixSockets: true` for all of them. Linux ignores the path list because seccomp can't filter by path, and there `allowAllUnixSockets: true` disables the blocking. The Linux filters cover x64/arm64 only, and when seccomp isn't available, sockets are unrestricted and a warning is shown.